**Q: I switched Claude Code to Amazon Bedrock last week and now `/logout` is gone. Did my install get corrupted?**

Your install is fine. The `/logout` command is unavailable whenever Claude Code uses Amazon Bedrock, because authentication in that mode is handled through AWS credentials. Which identity you use depends on how you supply those credentials, for example the profile named in `AWS_PROFILE`, exported access key variables, or an Amazon Bedrock API key in `AWS_BEARER_TOKEN_BEDROCK`. To change credentials from inside Claude Code, run `/setup-bedrock`, which reopens the setup wizard and lets you change your credentials, region, or model pins.